A game studio's self-hosted identity server signs tokens with an internal hostname as the issuer, and it publishes its keys at a bare IP address on port 8443. The developer wants build machines to reach the Claude API with those tokens.

Workload Identity Federation limits the issuer and JWKS (public key set) URLs that Anthropic fetches. They must use `https`, port 443, and a public DNS hostname resolving to public IP addresses. IP literals are not accepted, so the studio's key address is unusable as it stands.

These limits cover only fetched URLs. With the JWKS source set to `explicit_url` or `inline`, Anthropic compares `issuer_url` as a string, and it may name an internal host. The studio can keep its internal issuer name and either upload the keys with `inline` or serve them at a compliant address for `explicit_url`.